An appliance maker's Claude troubleshooting chat earns high marks in testing, yet reviewers reading whole conversations find bad endings. In one, the assistant mistook a dryer for a washer in its second reply, and the clear, polite replies that followed each scored well.

The cause is per-turn grading, where an eval scores each assistant turn independently. A turn can look fine on its own while being downstream of an earlier wrong turn, so the grader calls it good although the conversation isn't.

Multi-turn evals of a Claude app have two other options: grading the final response only, or grading the trajectory as a whole. The default is to grade the conversation outcome and to use per-turn grading only when it is explicitly wanted. The developer switches to asking whether the customer's dryer problem was actually addressed.